**Can a customer choose the expiry or token ID on the grants their Claude Managed Agents agents send us?**

No, Anthropic sets those values. In a workload authorization grant, the short-lived JWT that identifies an agent to your authorization server (beta, available by request), four Anthropic-set claims cover timing and uniqueness: `iat` is the issue time, `nbf` is the not-before time, `exp` is the expiry time, and `jti` is a unique ID. From a sample grant:

```json
{
  "iat": 1796745600,
  "nbf": 1796745585,
  "exp": 1796745645,
  "jti": "K7QZ3M2XVBN4WJ5RT6YHCD2PLE"
}
```

Check that the current time falls between `nbf` and `exp`, and that you haven't already accepted a grant with the same `jti`.